**If I pair our Slack workspace, is Claude Tag going to pop up in every channel overnight? We only want a small pilot.**

It won't join everything. Pairing does cover the whole workspace, meaning that after launch people can tag Claude Tag in any channel it has joined. Joining happens in three ways. At launch it enters the public channels you select, if the Launch step lists any. After that, members bring it in one channel at a time. It joins on its own only where an admin has set an auto-join channel-name rule. For your pilot, you can also limit Claude Tag to specific channels that you choose.